An `mcp_oauth` credential is the vault credential type in Claude Managed Agents (beta) that stores OAuth tokens for an MCP server. It has a `display_name` and an `auth` object. The `auth` object holds the type, the server URL, the current access token, its expiry and a nested `refresh` block. This example is for Notion:

```json
{
  "display_name": "Notion (workspace-foo)",
  "auth": {
    "type": "mcp_oauth",
    "mcp_server_url": "https://mcp.notion.com/mcp",
    "access_token": "<current access token>",
    "expires_at": "2026-04-02T14:00:00Z",
    "refresh": {
      "refresh_token": "<refresh token>",
      "client_id": "<your OAuth client_id>",
      "token_endpoint": "https://api.notion.com/v1/oauth/token",
      "token_endpoint_auth": { "type": "none" }
    }
  }
}
```